**Q: rmcp, Rust client. How do I negotiate the MCP protocol version so both newer and older servers work?**

Call `serve_with_lifecycle` on your `ClientConfig` and pass `ClientLifecycleMode::Auto`. In this mode, rmcp (the Rust library for the Model Context Protocol) first probes `server/discover` for protocol version `2026-07-28`. It falls back to the `initialize` handshake of the `2025-11-25` revision.

```rust
let session = config
    .serve_with_lifecycle(
        process,
        ClientLifecycleMode::Auto {
            preferred_versions: vec![ProtocolVersion::V_2026_07_28],
            legacy_version: Some(ProtocolVersion::V_2025_11_25),
        },
    )
    .await?;
```

Here `config` is the `ClientConfig` that identifies the client, and `process` is the `TokioChildProcess` running the server. The `preferred_versions` field holds the current revision, and `legacy_version` names the fallback. The Python and TypeScript clients in the MCP "Build an MCP client" tutorial probe and fall back in the same way.